# Worked example: mapping an event plan to Zoom Events API calls

Suppose a developer has an existing event and must add a session, a speaker, a ticket type and registration questions. The endpoint inventory in the partner-built Zoom plugin for Claude supplies the paths, all under `https://api.zoom.us/v2`.

```
POST /zoom_events/events/{eventId}/sessions
POST /zoom_events/events/{eventId}/speakers
POST /zoom_events/events/{eventId}/ticket_types
PUT  /zoom_events/events/{eventId}/questions
PUT  /zoom_events/events/{eventId}/ticket_types/{ticketTypeId}/questions
```

The first three calls are `createEventSession`, `createSpeaker` and `createTicketType`. The fourth, `updateRegistrationQuestionsForEvent`, updates the event-wide questions, and the fifth, `updateRegistrationQuestionsForTicketType`, updates those for one ticket type.

To check the result, the developer repeats each path with GET. That yields `getEventSessionList`, `getSpeakers`, `getEventTicketTypes`, `getRegistrationQuestionsForEvent` and `getRegistrationQuestionsForTicketType`.

Later corrections target a single item by its ID. On `/zoom_events/events/{eventId}/speakers/{speakerId}`, GET, PATCH and DELETE correspond to `getSpeaker`, `updateSpeaker` and `deleteSpeaker`, completing the five Speakers operations. A session works the same way at `/zoom_events/events/{eventId}/sessions/{sessionId}`, through `getEventSessionInfo`, `updateEventSession` and `deleteEventSession`. Those session calls are part of the Sessions tag, whose 15 operations make it the largest in the API.

Ticket types offer one method fewer at the item level. The path `/zoom_events/events/{eventId}/ticket_types/{ticketTypeId}` is listed with PATCH (`updateTicketType`) and DELETE (`deleteEventTicketType`) only. The Ticket Types tag totals eight operations, counting both levels of registration questions.